Directing a reviewer's verification time to where it matters is the reason Anthropic's `litigation-legal` plugin (claude-for-legal repository) sorts citations into tiers. Those retrieved through one of its research connectors (CourtListener, Trellis, Everlaw or Aurora) carry a source tag and are traceable. Those drawn from web search or the model's own knowledge need checking against a primary source before reliance, and the plugin flags them with `[verify]` or `[verify-pinpoint]`.